**Deployment budget updates apply going forward**

A budget update on a Claude Managed Agents (beta) deployment changes the spend cap for sessions that the deployment starts afterward. Sessions already running are left as they are. The reason lies in how the cap is applied: it is copied onto each session the deployment starts, so a session in progress holds the value that was in place when it began.